The tool use flow in the Claude Academy course on Claude with Amazon Bedrock is marked with the code component for each step, in execution order: JSON schema, ToolUse part, tool function, ToolResult part. The JSON schema is included with the request that the developer's server sends to Claude. The ToolUse part corresponds to Claude asking for external data. The tool function is the server code that fetches the data, and the ToolResult part comes last. Developers often build these components in a different order than they run.